An intern on a sales-tools team suspects that the embedded meeting in their React dashboard is hidden under the fixed sidebar and header. She needs the exact styling that brings the meeting to the front.

The dashboard uses Client View from the Zoom Meeting SDK for Web, which puts its full-page meeting interface in a container called `#zmmtg-root`. In React or Next apps, that interface can render behind the app layout. The zoom-meeting-sdk-web-client-view skill in the partner-built Zoom plugin gives this CSS as the fix:

```css
#zmmtg-root {
  position: fixed !important;
  inset: 0 !important;
  z-index: 9999 !important;
}
```

The fixed position and `inset: 0` make the container occupy the viewport, and the `z-index` of 9999 is there to put it above other fixed elements. All three declarations carry `!important`. She only styles the element, because the SDK adds it automatically and it should not be created or removed manually.